Olu develops a server whose tool list is filtered per user. The first batch of tools varies by who is signed in, but later batches look the same for everyone, so he considers marking the first as personal and the rest as shareable.

The Model Context Protocol (MCP) specification, version 2026-07-28, forbids that mix. The `cacheScope` field says who may cache a response, either `"public"` or `"private"`, and servers MUST apply the same value to all response pages of a given list request. If the first page of `tools/list` is `"private"`, all subsequent pages for that request MUST be `"private"` too. Only `ttlMs`, the freshness period in milliseconds, may vary by page:

```
Page 1: { tools: [...], ttlMs: 300000, cacheScope: "private" }
Page 2: { tools: [...], ttlMs: 60000, cacheScope: "private" }
```

Olu marks every page `"private"`.